Three outcomes follow when a Claude Managed Agents (beta) dynamic workflow (an agent-started job split among threads) runs into the server's additional limits and rules. Refused at the start, it never becomes a run. Started and then over one of those additional limits, the run ends with `result.error.type: "unknown_error"`. Started and then found to break a workflow rule that isn't a limit, it ends with `result.error.type: "program_error"`. All three cases produce a `workflow_run.error` event, which in the last two comes before the run's end.